`delivery_health.traces`, on each item of the Anthropic Terraform provider's `anthropic_beta_telemetry_destinations` data source, holds the most recent results of delivering spans to that telemetry destination. It has three read-only strings. `last_error` describes the most recent failed delivery and `last_error_at` gives the time of that failure; both are null until a delivery first fails. `last_success_at` is the time of the most recent successful delivery and is null until a delivery has succeeded.